Marcus, a freelance developer, recalls how the company-briefing agent acted at Stage 2 of the guided demo in Anthropic's agent-sdk-workshop repository. Now that he is in the warmup exercise, the booleans he used to flip are gone, and he can't see how to get that stage back.

In the `00-warmup` breakout, memory is one entry in `TOOL_CATEGORIES`, the list of tool categories that the agent is given. The starting config has tools, subagents and memory all on, which corresponds to Stage 3. To step back one stage, Marcus deletes the string `"memory"` from `TOOL_CATEGORIES`, leaves everything else as it is, and re-runs:

```bash
./workshop breakout 00-warmup
```

The result is meant to reproduce the guided demo's Stage 2 behavior, and the exercise is to see whether he recognizes it.